A payroll specialist at a retail chain twice began the fortnightly export only to find she lacked a login, and once finished it without knowing whether the file had arrived. She wants a list to tick before starting and another to tick after. The template of the `/runbook` skill in Anthropic's Operations plugin has a checklist for each moment:

```markdown
### Prerequisites
- [ ] [Access or permission needed]
- [ ] [Tool or system required]
- [ ] [Data or input needed]

### Verification
- [ ] [How to confirm the task completed successfully]
- [ ] [What to check]
```

Prerequisites comes before the Procedure section and covers three kinds of need: access or permissions, tools or systems, and data or inputs. Verification comes after the Procedure and lists how to confirm that the task completed successfully and what to check.